A karaoke app asks Claude for a one-line intro before each song. If the call fails, the app should skip the intro and start the music, yet the logs show the same request going out three times first.

Those are the automatic retries of the Anthropic Python SDK. The `max_retries` option has a default of 2, so the original attempt plus two retries makes up to three attempts. The failures that qualify are connection errors, timeouts, 408 Request Timeout, 409 Conflict, 429 Too Many Requests, and 5xx server errors.

Setting the option to zero on the client disables retries for all its requests:

```python
from anthropic import Anthropic

client = Anthropic(
    max_retries=0,  # default is 2
)
```

If only the intro call should skip retries, `client.with_options(max_retries=0).messages.create(...)` applies the setting to that request alone.